After revising the instructions of a music school's lesson-planning assistant, a Java tool posts "now on version 2" to the team chat. It said the same thing before the revision, and the developer suspects that the change was never saved.

The tool is reading the wrong variable. With Claude Managed Agents, an update that changes the agent (the stored model, system prompt and tools) creates a new version, and the Java SDK's beta `update` call reports it on the object it returns. The `agent` object from earlier still holds the value that was supplied in the update params.

```java
var updatedAgent = client.beta().agents().update(agent.id(), AgentUpdateParams.builder()
    .version(agent.version())   // supplied to the update
    .system("You plan weekly piano and violin lessons.")
    .build());
System.out.println("New version: " + updatedAgent.version());
```

The chat message should therefore be built from `updatedAgent.version()` and not from `agent.version()`.